**Q: My GitLab clone has two remotes. Anything I should do before running `/ship`?**

Yes: push the new branch yourself first. Claude Code's `/ship` command can ordinarily commit your work, push your branch, and open the pull request, which GitLab calls a merge request. A clone with more than one remote changes the preparation on certain hosts.

The rule covers GitLab, Bitbucket, and Azure DevOps. In a clone for any of those three, having more than one remote means that you push a new branch on your own before typing `/ship`. Since your clone is on GitLab and has two remotes, push the branch from your shell, then return to Claude Code and run the command.